**Checking a Zoom webhook's signature**

To decide whether a Zoom webhook carries a valid signature, a server recomputes the expected value and compares it with the `x-zm-signature` header. The message to hash joins `v0`, the value of the `x-zm-request-timestamp` header and the stringified request body with colons:

```javascript
const payload = `v0:${timestamp}:${JSON.stringify(req.body)}`;
```

An HMAC-SHA256 of that string, keyed with the webhook secret and written in hex, gets `v0=` placed in front of it. The request passes when the two values are equal. The partner-built Zoom plugin in anthropics/knowledge-work-plugins implements these steps as `verifyWebhookSignature` in its "Meeting Details with Event Subscription" use case.